List User Activity, a beta endpoint of the Claude API at `GET /v1/organizations/analytics/users`, returns activity metrics for each user in an organization. It is available to organizations on a Claude Enterprise plan and requires an API key with the `read:analytics` scope. A basic curl call passes that key as a Bearer token in the `Authorization` header and sets `anthropic-version`:

```bash
curl https://api.anthropic.com/v1/organizations/analytics/users \
    -H 'anthropic-version: 2026-10-21' \
    -H "Authorization: Bearer $ANTHROPIC_API_KEY"
```